Requests from Claude Code that arrive at a gateway missing your generated headers, with an error visible in `/status`, can mean the header command failed on its first run or on a rerun triggered by a `401`, a `403`, or a JSON Web Token (JWT) close to expiry. A failure during the timed refresh, at five minutes or your configured interval, has a milder result, because the earlier headers stay in use. The command in question is the one set in `customHeadersHelper`, which needs Claude Code v2.1.341 or later.